The competitive-brief skill in Anthropic's product-management plugin specifies what two of its brief's parts contain. Competitor Overview gives, for each competitor, a company summary (founding, size, funding or revenue if public, target market), product positioning, and recent momentum (launches, funding, partnerships, customer wins). Positioning Analysis examines how each competitor positions itself through four elements: target customer, category claim, key differentiator and value proposition.